**Why the same Claude Code background command works in a terminal but fails in a script**

In an untrusted directory, starting a Claude Code background session from a terminal opened in that session's directory brings up the workspace trust dialog, and accepting it lets the session begin. A script has no way to present that dialog. Neither does a restart issued from some directory other than the session's own. In those cases Claude Code declines to start the session and reports `Workspace not trusted`.